**AfterShip Post-Purchase plugin for Claude: which tools deal with shipments?**

Five tools in the AfterShip Post-Purchase plugin carry "shipment" in their names: `list_shipments`, `get_shipment`, `update_shipment`, `retrack_shipment`, and `mark_shipment_status`. Two more tools concern options, namely `list_tracking_filter_options` and `get_field_options`. These names line up with what the marketplace listing says Claude can do in conversation, which includes searching shipments, reviewing delivery status, correcting shipment records, retracking stalled parcels, and marking a final delivery status. Claude performs the correcting, retracking, and status marking with your confirmation, scoped to your organization and your own AfterShip role.